**The tax-prep skill: a two-link chain**

The small-business plugin that Anthropic publishes in the GitHub repository anthropics/knowledge-work-plugins includes a skill called tax-prep, which prepares tax materials by running two other skills in a fixed order. The first link, `month-end-prep`, confirms that the books are closed and reconciled. The second link, `tax-season-organizer`, takes those closed numbers and either calculates the quarterly estimated payment or builds the year-end 1099-NEC list (1099-NEC is the US form for reporting payments to contractors) and the accountant packet.

The skill states the order as "Books first, then tax materials," and it calls the dependency not optional. Its reasoning is that an estimate calculated on unreconciled books is a number the owner will send to the IRS.

The second link works only from the reconciled figures that the first link produced. On the quarterly path, the input is closed-books year-to-date net income, and the output is a breakdown of the estimated payment with its due date and a full table of assumptions. On the 1099 path, the input is reconciled payment detail at the level of each payee, and the output is a 1099-NEC candidate list showing W-9 status (whether the payee's tax information form has been collected), plus an action list of missing W-9s. A run can produce both.

Whichever path runs, the result is prep material for a CPA, the owner's accountant, and never tax advice. The skill has no gate on producing the packet, but it never files anything. It tells Claude to open every deliverable with this line: "Prepared for review by your accountant — not tax advice."